Legacy artifacts are Claude artifacts that were made in a chat before September 16, 2026. An artifact is a piece of work, such as a document or small interactive tool, that opens beside the conversation. Legacy artifacts keep working, and you can still publish and share them, but you can't make new ones. The controls at the top of the artifact panel let you view a legacy artifact's code, copy its content, or download it.